**Refusing Claude Console sign-ins from organizations you don't allow**

Blocking Claude Desktop users from signing in to an unapproved Claude Console organization takes an app update and two keys. First bring every device to Claude Desktop 5.11492.0 or later, since older versions disregard the enforcement key and, on Linux, handle it as an error in `managed-settings.json`. Then put the IDs of the organizations that you allow in `forceLoginOrgUUID`. Within that same managed profile, turn on enforcement by giving `enforceConsoleSignInOrgList` the value `true`.